Turning off thinking on Claude Platform, meaning a response with no up-front reasoning, is supported on these ten model IDs:

- `claude-opus-5`
- `claude-sonnet-5-5`
- `claude-sonnet-5`
- `claude-haiku-5-5`
- `claude-haiku-4-5-20251001`
- `claude-opus-4-8`
- `claude-opus-4-7`
- `claude-opus-4-6`
- `claude-sonnet-4-6`
- `claude-opus-4-5-20251101`

Two of the IDs carry a date suffix, `claude-haiku-4-5-20251001` and `claude-opus-4-5-20251101`, and the other eight are listed without one.